**Q: Our team runs one service on the Claude Messages API and another on Managed Agents. Can both share a single web fetch config?**

A: No, because the two products set up web fetch differently. Web fetch is the tool that lets Claude retrieve the full content of webpages and PDF documents. In the Messages API, you add a `web_fetch` entry to the request's `tools` array, and its settings go on that entry: `max_uses`, domain lists, `citations` and `max_content_tokens`.

```json
{"type": "web_fetch_20250910", "name": "web_fetch", "max_uses": 5}
```

Managed Agents bundles web fetch into the agent toolset, and it is on by default as soon as that toolset is added. There, domain lists (without paths) and `max_content_tokens` belong on the toolset's `web_fetch` entry, while `max_uses`, `citations` and `cache_control` are not available.